Aisha has Claude Code migrating a test suite on her laptop and needs to walk to a meeting room with only her phone, or perhaps use the shared computer there. She wants the same conversation, not a new one.

With Remote Control active, the session keeps running on her laptop while another device acts as a window into it, so the laptop has to stay on and the `claude` process has to keep running. She has three ways in:

1. Open the URL that Claude Code displays in any browser, which goes to claude.ai/code.
2. Scan the QR code shown alongside the URL, which opens it in the Claude app. If she started with `claude remote-control`, pressing spacebar toggles the QR code display.
3. Open claude.ai/code or the Claude app and find the session by name in the session list. In the Claude mobile app, that list is in the Code tab.